**How to load a real commit into a diff review playground**

The diff review template of the playground skill (playground plugin, anthropics/claude-plugins-official) gives a three-step procedure for building a diff viewer for a specific commit.

**1. Get the commit.** Run:

```
git show <commit> --format="%H%n%s%n%an%n%ad" -p
```

**2. Parse the output into `diffData`.** This JavaScript array holds one object per file, with a `file` path and a list of `hunks`. Each hunk has a `header`, which is the `@@` line, and `lines`. Every line records `type`, `oldNum`, `newNum` and `content`:

```javascript
const diffData = [
  {
    file: "path/to/file.py",
    hunks: [
      {
        header: "@@ -41,13 +41,13 @@ function context",
        lines: [
          { type: "context", oldNum: 41, newNum: 41, content: "unchanged line" },
          { type: "deletion", oldNum: 42, newNum: null, content: "removed line" },
          { type: "addition", oldNum: null, newNum: 42, content: "added line" },
        ]
      }
    ]
  }
];
```

In this sample, the deletion has a null `newNum` and the addition has a null `oldNum`.

**3. Include the commit metadata in the header section.** In the template's layout, the commit header shows the hash, message and author/date. It sits next to the diff content, where files appear with hunks, line numbers and +/- indicators. The prompt output panel stays fixed at bottom-right with its "Copy All" button and shows every comment formatted for the prompt.

For prompt generation, each rendered line element also carries metadata in four data attributes: `data-line-id`, `data-file`, `data-line-num` and `data-content`. The template's own illustration is:

```html
<div class="diff-line addition"
     data-line-id="0-1-5"
     data-file="src/utils/handler.py"
     data-line-num="45"
     data-content="subagent_id = tracker.register()">
```